Kwame is reviewing three features his team has planned for a logistics product and wonders which ones to break into separate requests to Claude. One weighs several packaging options for a shipment, one runs several kinds of analysis on a delivery route, and one has a second step that depends on the first step's output.

A parallelization workflow splits a task into sub-tasks, runs them simultaneously, and aggregates the results. It works well when a complex task can be broken down into independent sub-problems. The signs to look for are Claude being asked to consider multiple options, perform several types of analysis, or handle different aspects of the same problem simultaneously. The packaging and route features match those signs. The third feature does not, because its steps are not independent.